**Q: I'm new to this. Some of my blocked Fable 5 responses have a `fallback_credit_token` and some show `null`. Is something broken?**

Nothing is broken. When safety classifiers block a Claude Fable 5 request, `stop_details` carries a `fallback_credit_token`, a value that lets a retry on Claude Opus 4.8 bill the cached prompt prefix at the cache-read rate. The token is present only when the blocked request had a billable cached prefix, and it is `null` otherwise, so your code should handle both cases. Redeeming it is for client-side fallback only, where your application sends the retry. If you use the server-side `fallbacks` parameter, the cache-read billing is applied automatically and you do not redeem a token.